**Legacy (disabled) in the Claude Tag version setting**

**Legacy (disabled)** is how the **Claude Tag version** setting displays the earlier Claude in Slack, the per-user version of the `@Claude` app that is retired. A Slack workspace or channel can't be switched to this value. It appears on workspaces and channels that have not yet moved, and an admin moves them off it by setting **Claude Tag version** to **New**, which is Claude Tag, on the **Advanced** tab of their page under **Claude's access > Channels**.